An overnight job has Claude rewrite hundreds of product descriptions through a file-writing tool. Its first version retried forever on broken tool arguments. The second counted failures over the whole night and quit after three unrelated glitches.

The job uses the Claude API's eager input streaming (`"eager_input_streaming": True`), where the Python SDK raises `ValueError` during streaming for tool JSON it cannot parse. The right cap covers consecutive failures of one turn:

```python
json_retries = 0
while True:
    try:
        with client.messages.stream(
            model="claude-opus-5-6",
            max_tokens=64000,
            tools=tools,
            messages=messages,
        ) as stream:
            for event in stream:
                pass
            response = stream.get_final_message()
        json_retries = 0
    except ValueError:
        json_retries += 1
        if json_retries > 2:
            raise
        continue
    break  # a full loop handles response here
```

Each failure increments the counter, and the error is re-raised once it exceeds 2. A successful turn resets it to 0. API errors such as `anthropic.RateLimitError` are not `ValueError`, so they pass through this guard and need their own handling.